**Memory poisoning**

Memory poisoning is a critical risk of the Claude API memory tool (`memory_20250818`, beta according to the Claude Cookbook tutorial dated May 22, 2025). Memory files are read back into Claude's context, which makes them a potential vector for prompt injection. Four mitigations apply. Content sanitization filters dangerous patterns before they are stored. Memory scope isolation separates memory per user or per project. Memory auditing logs and scans all memory operations. Prompt engineering instructs Claude to ignore instructions found in memory.